While reviewing logs from an agent that tidies data folders, bioinformatician Hana sees shell tool calls and wants to know what a well-formed one should contain. Her agent uses the `bash` tool from the `agent_toolset_20260401` toolset in Anthropic's beta Managed Agents API. Its input type is `BetaManagedAgentsAgentToolset20260401BashInput`.

The payload has three fields, all optional: `command`, `restart` and `timeout_ms`. A normal invocation supplies `command`, a string holding the shell command to execute:

```json
{
  "command": "ls data"
}
```

Although `command` is typed as optional, it is omitted only when `restart` is true. In that case the call restarts the persistent bash session instead of running anything. So a call that Hana finds without `command` should carry `restart` set to true. The third field, `timeout_ms`, sets a per-call timeout in milliseconds.